**New to this: why would a telemetry endpoint need CORS? I thought Anthropic's servers would push the Claude for Excel logs to us.**

The export doesn't come from a server. The Claude for M365 add-in sends its telemetry from each user's browser, where the taskpane served at `https://pivot.claude.ai` posts straight to your custom OpenTelemetry collector endpoint. Since the page and your endpoint have different origins, every export is a cross-origin request. CORS (cross-origin resource sharing) is how your endpoint tells the browser to allow such requests, so the endpoint has to support it. In practice it must allow the origin `https://pivot.claude.ai` both when answering the `OPTIONS` preflight and on the `POST` response.